**Before and after: expense work at Brex customers**

Anthropic's case study contrasts traditional spend management with the platform that Brex, a financial services company, rebuilt using Claude in Amazon Bedrock.

**Submitting expenses.** Traditionally, employees lost time to tedious data entry. In Brex's conversational expense submission, the system reads context such as calendar events, location data and spending patterns, then categorizes expenses and applies compliance rules with no manual input. The case study says Brex automates 60% of expenses and that auto-generated receipts and expense documentation save customers about 73,600 hours monthly. Its headline figures are a separate pair: 75% of expense transactions automated and 169,000 hours saved per month.

**Auditing.** Managers and auditors used to click through numerous expense reports, often without clear context for why they had to act. Brex's intelligent expense auditing is an AI-first workbench that proactively groups related expenses, flags policy concerns and attaches explanations with recommended actions.

**Deciding what people look at.** Finance teams can now concentrate on exceptions instead of checking everything, which the case study calls a trust-based system that scales. Brex Engineering Manager Tim Foster put it this way: "We would rather have people review by exception rather than review as the default."

**Compliance.** The industry standard is around 70%, and the case study reports 94% for Brex customers. It credits AI-driven anomaly detection that covers 100% of transactions and spots out-of-policy spend line item by line item.